To use Apollo.io from Claude Code, a user runs two slash commands and then restarts Claude Code, which ensures that the Apollo MCP server starts correctly. One command registers the marketplace, and the other installs the plugin from it:

```
/plugin marketplace add apolloio/apollo-mcp-plugin
/plugin install apollo@apollo-plugin-marketplace
```

The marketplace is added first. Together with the restart, these commands complete the installation of the Apollo plugin.